**Writing command docs that a beginner can follow**

"Run the command" is preferred over "The command can be run" when documenting a Claude Code slash command, because the recommended voice is active. The same guidance assumes a beginner is reading, cuts unnecessary words, keeps to one set of terms from start to finish, and organizes the page with headings, lists and code blocks. Together these make up the Documentation Style list in the command-development skill of the plugin-dev plugin, hosted in anthropics/claude-plugins-official.